By default, a coordinator of type `multiagent_20261001` in Claude Managed Agents (beta) has more delegation targets than `subagents.predefined_agents` shows, since it can also define new agents of its own. Such an agent uses the same model as the coordinator and the coordinator's full tool set. If the coordinator runs on `claude-opus-5-6`, so does the agent it defines. These are called inline agents, and setting `subagents.inline_agents` to `{"type": "disabled"}` keeps delegation to the listed roster.